Marisol manages a small landscape design studio, and she avoids putting her staff on tools that are still in a test phase. A colleague had mentioned a shared board where a team thinks through ideas together with Claude, and she wanted to know whether it was still a trial.

The feature is Claude Whiteboards, and Anthropic's Claude changelog announced that it is generally available. It entered beta in November and has since left that beta, which answers Marisol's question about its status.

With Claude Whiteboards, her designers brainstorm with Claude on one shared board. The announcement said the feature was rolling out to Free, Pro, Max, Ultra, Team, and Enterprise plans, and it pointed new users to the Help Center to get started.